Claude's file creation feature can read a complex dataset and produce several coordinated files that tell a consistent story. As an example, one CSV holding hundreds of survey responses becomes three deliverables in the Claude app: a PowerPoint presentation with key findings and visualizations, a detailed PDF report with an executive summary and recommendations, and an Excel workbook with organized raw data and analysis tabs. Each file keeps professional formatting and opens directly in Office or Google Workspace.